The merger-model skill is one of the skills in the investment-banking plugin in Anthropic's GitHub repository anthropics/financial-services. It builds accretion/dilution analysis for M&A transactions, which measures whether a deal raises or lowers the acquirer's earnings per share (EPS). The skill models three things: the pro forma EPS impact, sensitivities to synergies, and purchase price allocation. Its description names three occasions for using it: evaluating a potential acquisition, preparing merger consequences analysis for a pitch, and advising on deal terms.